**`--max-turns` in the Claude Code Base Action**

`--max-turns` is the Claude Code CLI flag that limits the number of conversation turns. In the Claude Code Base Action, a GitHub Action that runs Claude Code in workflows, the flag goes inside the `claude_args` input, which holds CLI flags. The README's example sets the limit to 5 and places it next to `--allowedTools`:

```yaml
- name: Run Claude Code with limited turns
  uses: anthropics/claude-code-base-action@beta
  with:
    prompt: "Your prompt here"
    claude_args: |
      --allowedTools "Bash(git:*),Read,Glob,Grep"
      --max-turns 5
    anthropic_api_key: ${{ secrets.ANTHROPIC_API_KEY }}
```